**Q: Once the interview is done, does the privacy-legal plugin just leave me at a blank prompt, or does it suggest some real work?**

It suggests work. The cold-start-interview skill in Anthropic's claude-for-legal privacy-legal plugin tells Claude to propose first tasks after setup. One is to diff your privacy policy against your actual data collection, because the two sometimes drift apart. Another is to take on a customer data processing agreement (DPA) if you have one in the queue. The third is conditional: if your volume of data subject access requests (DSARs) is high, Claude is to offer a DSAR response template built from your systems list, the record of places where user data lives.